The saas-msa-review skill in Anthropic's claude-for-legal repository expects the practice profile, which records a legal team's playbook, to hold four separate positions on liability. They are the direct cap (as a multiple of fees), indirect damages (excluded, capped or uncapped), the carveout list (what is acceptable above the cap), and the cap base (which definition the team will accept). When the playbook offers only one "standard position" field, the skill tells Claude to suggest splitting it into direct/indirect/carveouts/base.